**Q: I assume I can't count on in-meeting chat being there when my Zoom Linux bot wants to post an AI insight. True?**

True. According to the Zoom plugin's Meeting SDK Linux guide, only some SDK versions support in-meeting chat, so its example makes two checks before posting. It fetches the chat controller from the meeting service and confirms the pointer is non-null, then confirms that `CanSendChat()` returns true. `SendChatTo(...)` runs only when both checks pass:

```cpp
auto* chat_ctrl = meeting_service->GetMeetingChatController();
if (chat_ctrl) {
    if (chat_ctrl->CanSendChat()) {
        chat_ctrl->SendChatTo("AI detected action item: ...");
    }
}
```